Amazon S3 customer-owned storage on Claude Platform needs no cleanup setup from the customer for Sealed Safety Data. Under Enterprise Frontier Safeguards (EFS), which is in beta, this data consists of prompts, responses, and model reasoning encrypted in Anthropic's format. Anthropic deletes an object from the bucket once everything in that object is past the retention period, which runs up to 28 days after the request is sent. Old versions and some objects stay longer.